**I admin one Console org inside our company's Claude Enterprise tenant, and we haven't accepted EFS. What's my part in getting the Compliance API enabled?**

Your part is to ask. A Claude Enterprise tenant has one parent organization that centralizes identity, SSO and SCIM, and the workload organizations beneath it, yours included, are its linked organizations. The Compliance API is enabled at the parent level, and that cascades to every linked organization, both claude.ai and Claude Console.

A linked Console organization without Enterprise Frontier Safeguards (EFS) has nothing to turn on in Claude Console. Ask whoever manages the parent organization to enable the Compliance API, or contact your account team.